Mei answers a background job's question from her Model Context Protocol (MCP) client and gets a normal acknowledgment, yet the job does not move. She had sent a field named `not_requested_parameter` where the server wanted `input`.

The server is following the persistent, Tasks-based workflow of Multi Round-Trip Requests (MCP proposal SEP-2322, Final, created 2026-02-03). A `tasks/input_response` request that is well-formed but missing required information is still acknowledged with a `JSONRPCResultResponse`:

```json
{
  "id": 4,
  "jsonrpc": "2.0",
  "result": {
    "_meta": {
      "io.modelcontextprotocol/related-task": {
        "taskId": "echo_dc792e24-01b5-4c0a-abcb-0559848ca3c5"
      }
    }
  }
}
```

That reply confirms receipt. The server does not proceed, and the task status stays `input_required`. The next `tasks/result` call returns a new input request for the needed information, which Mei's client can answer correctly. The current MCP specification governs wherever it differs from this historical proposal.